Elena cannot reproduce the bug the same way twice. In her Electron app with embedded Zoom meetings, a notification sometimes fires three times and sometimes never appears, with no pattern she can see.

The Zoom plugin's Meeting SDK Electron preflight runbook, in Anthropic's knowledge-work-plugins repository, covers this in its fast decision tree. Random event behavior points to listeners that were attached multiple times or detached too early.

Elena searches her code for each place that adds or removes a Zoom Meeting SDK listener and compares the timing with other guidance in the runbook. Event handlers are registered in the first lifecycle step, along with SDK initialization, and listeners and subscriptions are removed during component or app teardown. She looks for any attachment that can run more than once and for any removal that happens before teardown.